# Environment Variables in a Zoom Contact Center Integration

The Zoom plugin is a Claude plugin for planning, building and debugging Zoom integrations. It lives at `partner-built/zoom-plugin` in Anthropic's knowledge-work-plugins repository on GitHub. Its contact-center skill includes a reference file that names nine standard keys for a `.env` file, the file in which a project keeps its environment variables: `ZOOM_CLIENT_ID`, `ZOOM_CLIENT_SECRET`, `ZOOM_REDIRECT_URI`, `ZCC_CHAT_ENTRY_ID`, `ZCC_VIDEO_ENTRY_ID`, `ZCC_ZVA_ENTRY_ID`, `ZCC_CAMPAIGN_API_KEY`, `ZCC_WEB_API_KEY` and `ZCC_SCHEDULED_CALLBACK_API_KEY`.

The first three keys concern OAuth, the authorization scheme in which an app obtains tokens. `ZOOM_CLIENT_ID` is the OAuth app's identity for Contact Center APIs, and `ZOOM_CLIENT_SECRET` is used for OAuth token exchange. The skill marks both as required for API/OAuth integrations, and a developer finds both at Zoom Marketplace -> OAuth app -> App Credentials.

`ZOOM_REDIRECT_URI` carries a different condition. It holds the OAuth callback URL, and the skill ties it to the user OAuth flow. Its location is Zoom Marketplace -> OAuth redirect/allow list, not the App Credentials location that holds the client ID and secret.

Some values that an integration handles are not among the nine keys at all. The skill sets them apart as runtime-only values. One is `ZOOM_ACCESS_TOKEN`, which shares the `ZOOM_` prefix with the three OAuth keys but is not listed as a standard `.env` key. The others are the contact and session IDs that Contact Center runtime APIs issue.